Presien supplies its end users with starter instructions and pre-built Skills, which they add to their own Claude Project connected to Presien's MCP server. Users of /loop, Presien's agentic intelligence platform, also get pre-built agents. Interactions are contextualized to each customer's fleet, sites and risk thresholds. In Anthropic's case study, CEO Mark Richards said: "Skills let us build repeatable workflows, like generating a branded safety report or drafting a site escalation, that anyone on the team can trigger in seconds."